While adding embedded interfaces to her company's chat client, Farah logs the messages passing between the client and a third-party chart. She recognizes `tools/call` from her Model Context Protocol (MCP) work, but most method names are new to her, and she suspects the chart's author invented a private format.

The traffic is normal for MCP Apps, the interactive UIs that render inside an MCP host. An app and its host talk through a JSON-RPC protocol that forms its own dialect of MCP, and its messages fall into three groups. Some requests and notifications are shared with the core MCP protocol, and `tools/call` is one of them. Some are similar to core ones, for example `ui/initialize`. Most are new and carry a `ui/` prefix on the method name. A parser built only for core MCP methods would therefore miss most of this exchange.